**I have a 600,000-word archive. Will it fit in Claude Sonnet 5's 1M-token window?**

Probably not. On Claude's current tokenizer, introduced with Claude Opus 4.7, 1M tokens holds roughly 555k words, or about 2.5M Unicode characters. A 600,000-word archive is past that estimate, so expect to trim or split it.

The figure that makes it look feasible is the older one: models before the current tokenizer fit about 750k words in 1M tokens. The same text therefore takes more tokens on the current tokenizer. All of these conversions are approximate, so leave some margin when your text lands near 555k words or 2.5M characters.